**Zoom webhook verification: the two mechanisms**

The webhook verification reference in the partner-built Zoom plugin for Claude, kept in the anthropics/knowledge-work-plugins GitHub repository, says that Zoom provides two verification mechanisms for webhooks. The first is URL validation, which verifies your endpoint during setup. The second is request signature verification, which verifies each webhook request. They differ in timing: URL validation belongs to the moment an endpoint is configured, while the signature check applies to every request that arrives.